While testing a garden supplier's help page, Sofia clicks the support button the instant the page appears, before anything is ready. She asks the developer how to prevent early clicks.

The complete customer example in the Cobrowse get-started guide of the partner-built Zoom plugin for Claude starts the button disabled, labelled "Loading...". Once `ZoomCobrowseSDK.init` succeeds, the callback saves the session in `sessionRef` and enables the button:

```html
<button id="cobrowse-btn" disabled>Loading...</button>
```

```javascript
let sessionRef = null;

ZoomCobrowseSDK.init(settings, function({ success, session, error }) {
  if (success) {
    sessionRef = session;
    document.getElementById("cobrowse-btn").disabled = false;
    document.getElementById("cobrowse-btn").innerText = "Start Support Session";
  }
});
```

Keeping the session in the outer `sessionRef` variable lets the click handler reach it later. That handler fetches the customer's JSON Web Token (JWT) from the developer's server and calls `sessionRef.start({ sdkToken: token })` inside a try/catch that logs any failure.